The subagent-per-domain design, in which an orchestrator agent passes work to a separate subagent for each commerce domain, is called suboptimal in Anthropic's "A guide to the anatomy of effective commerce agents." The guide's reasoning is that a commerce conversation is one tightly coupled session across multiple intents and turns. The orchestrator holds the cart or staged changes, the user's preferences and the conversation history. Each handoff to a subagent is state-lossy, often hurts response quality, can cost several times the tokens, and adds seconds of latency.